`session.receive` is the Claude Code mod event that fires when a message arrives for the session, before Claude reads it. The event carries `e.text` and `e.origin.kind`, whose values include `peer` or `peer-send-message` for another session or agent, `task-notification`, and `scheduled-trigger`. Returning `next(e)` passes the message through unchanged, and returning `{ consumed: reason }` keeps it from Claude. The sender's name on a received message is whatever the sender wrote, so a mod must not base a decision on it.

```javascript
on('session.receive', async ($, e, next) => {
  return next(e)
})
```